Priya has joined a platform team that manages its Anthropic setup as code, and her first ticket asks for an inventory of the tunnels that MCP server traffic is routed through. She would rather have her configuration look them up than keep a list by hand.

The Anthropic Terraform provider, installed from the source address `anthropics/anthropic` and currently in public beta, has a data source for this called `anthropic_beta_tunnels`. It lists tunnels and returns them in `items`, a read-only attribute holding a list of nested objects, one per tunnel.

```hcl
data "anthropic_beta_tunnels" "inventory" {}

output "tunnels" {
  value = data.anthropic_beta_tunnels.inventory.items
}
```

Because `items` is read-only, Priya reads from it and never sets it. The provider is beta pre-release software, so breaking changes may later require updates to her configuration.